**Three tools for a gym chain's membership desk**

Members of a gym chain email questions about freezing a plan. The agent answering them must keep a draft and look things up in the help center, and the developer worries that a colleague will later switch on another tool without thinking about approvals.

This Python toolset for Claude Managed Agents (beta) covers both concerns:

```python
tools = [
    {
        "type": "agent_toolset_20260401",
        "default_config": {
            "enabled": False,
            "permission_policy": {"type": "always_ask"},
        },
        "configs": [
            {"name": "read", "enabled": True,
             "permission_policy": {"type": "always_allow"}},
            {"name": "write", "enabled": True,
             "permission_policy": {"type": "auto"}},
            {"name": "web_fetch", "enabled": True,
             "allowed_domains": ["help.example.com"],
             "permission_policy": {"type": "auto"}},
        ],
    },
]
```

A permission policy decides whether the server allows, holds or evaluates a call. With `always_ask` in `default_config`, any tool enabled later without its own policy waits for approval. The `write` and `web_fetch` tools can use `auto`, where the server evaluates each call, because with them a member's ticket can only lead to changed sandbox files or opened help center pages.